**Self-test: match each request to the right tool**

Project tags (beta) are labels such as `cost_code` = `CC-4410` that a Claude Enterprise organization puts on claude.ai projects so that reports group usage and cost by them. For each request, decide whether they're the answer.

1. A manager wants a cap on what each member of the organization can spend.
2. An operations lead wants a combined figure for two projects that belong to the same cost center.
3. An admin wants to change Claude's settings in Slack.
4. A developer in a Claude Console organization wants cost split by team.
5. A Claude Enterprise organization keeps its billing codes in an internal system and has hundreds of projects.

**Answers**

1. Use the Spend Limits API, which sets a spend limit on each member. Project tags classify spend and aren't the tool for this.
2. Use project tags. Set `cost_code` to the same value on both projects, and a report grouped by `cost_code` adds them into one total. Each project can also carry other tags, such as `team` = `research`, with one value per tag key.
3. Use the Claude Tag API. Those Slack settings are unrelated to project tags.
4. Project tags aren't for Claude Console organizations. The developer can break down cost by workspace with the Usage and Cost Analytics API.
5. Use project tags. Two of their intended cases apply: codes held in another system that claude.ai should match, and more projects than anyone can tag by hand. Charging spend back to a cost center or client-matter number is a third.